**The two arguments of `moderate_message_with_definitions`**

`moderate_message_with_definitions(message, unsafe_category_definitions)` is a Python example for content moderation with the Claude API. It builds on the simpler `moderate_message` function, which accepts an `unsafe_categories` collection of bare names. Here the second argument is a mapping from category name to definition, formatted like this:

```python
unsafe_category_str = "\n".join(
    f"{category}: {definition}"
    for category, definition in unsafe_category_definitions.items()
)
```

The resulting string is placed inside `<categories>` tags in the prompt. The first argument, the user content being assessed, goes inside `<message>` tags.